**Refactoring tip: define the shared request fields once**

Hand-written message thread code in Python has three call sites for `client.beta.messages.create`: one that creates a thread, one that continues it, and one that sends the conversation with no thread. (A message thread is a beta feature of the Claude Messages API that keeps a conversation on the server for a short time.) A continue request has to use the same fixed fields as the create request that began its thread, so an edit to one call site that misses another is a real hazard. Two constants remove it:

```python
FIXED = dict(
    model="claude-opus-5-6",
    max_tokens=16000,
    cache_control={"type": "ephemeral"},
)
BETAS = ["message-threads-2026-08-12"]

def create(messages):
    return client.beta.messages.create(
        **FIXED, system=SYSTEM, messages=messages,
        thread={"type": "create"}, betas=BETAS)

def cont(new_messages, previous_id):
    return client.beta.messages.create(
        **FIXED, messages=new_messages,
        thread={"type": "continue", "previous_message_id": previous_id},
        betas=BETAS)

def plain(messages):
    return client.beta.messages.create(
        **FIXED, system=SYSTEM, messages=messages)
```

Two things stay out of `FIXED` deliberately. The `system` prompt is excluded because a continue request that includes it gets a 400. The beta is excluded because it travels with `thread`: both threaded calls need the pair on every request, and the unthreaded call sends neither. With cURL, the same beta value goes in the `anthropic-beta` header.

Keep these three functions private. The rest of the application should call a single entry point that chooses among them, handles replays and falls back when threading fails:

```python
from anthropic.types.beta import BetaMessage, BetaMessageParam

def send(new_messages: list[BetaMessageParam]) -> BetaMessage: ...

send([{"role": "user", "content": "Hi! I have a question about an order."}])
```

Each call to `send` passes only the messages of the new turn.